Two engineers disagree about scoring their Claude-powered wedding catering bot, which settles menu, headcount and date over a dozen messages. One wants a mark on every reply, and the other cares only about how the chat ends.

When the input to an eval (test cases, a runner and a grader) is a multi-turn conversation, the team has to pin down what gets graded. There are three choices: the final response only, each assistant turn independently, or the trajectory as a whole.

The recommended default is to grade the conversation outcome, and to grade per turn only when someone explicitly wants that. The reason is that a turn can look fine alone while following from an earlier wrong turn. For the catering bot, the default means asking whether the conversation ended with the right menu, headcount and date.